**Why would Claude Haiku 5.5 act as if it never saw a customer's comment? My loop relays those comments in a `role: "system"` message after the tool output.**

The placement is the likely cause. After tool results, Claude Haiku 5.5 and Claude Sonnet 5.5 can treat a user's words inside a system message as a prompt injection and ignore them. Relay the customer's words as a text block after the last `tool_result` in the user message instead.

A system message suits an updated value that comes from you, the operator of the Claude API application. There is one more caution for Claude Sonnet 5.5: it can ignore your own instructions and reminders in the same way if they come after every tool result. Send a system message only when something has changed.